**Handling certificates from Claude**

Five operations cover certificates when Claude works with Anrok tax data. Claude can create a certificate with `create_certificate`, create a certificate request with `create_certificate_request`, fetch one certificate with `get_certificate`, list them with `list_certificates`, and archive one with `archive_certificate`. All five belong to the Anrok plugin, whose Claude marketplace listing names exemption certificates among the data that Claude can read once Anrok is connected.